**There seem to be two ways to get Claude on Google Cloud. I want an agent with adaptive thinking in Managed Agents, so is there any difference between them?**

There is. Claude Models on Google Cloud (Anthropic managed) lists adaptive thinking for both the Messages API and Managed Agents. Claude Models on Google Cloud (Google managed) lists it for the Messages API only. For your case, the Anthropic-managed option is the one with the listing.

Adaptive thinking lets Claude determine for each request whether to think and for how long. In Managed Agents it is always on. In the Messages API it's on by default, and where it is off by default you set `thinking` to `{"type": "adaptive"}`.